# How to enable Claude models in Amazon Bedrock for Claude Desktop on 3P

Claude Desktop on 3P can use a Claude model on Amazon Bedrock once that model is enabled in the AWS account that hosts Amazon Bedrock. Enabling models is the first step of the AWS setup, which an administrator performs once, no matter which authentication approach the deployment uses.

**Before starting.** Use an AWS role that can use Amazon Bedrock, can manage IAM Identity Center, and holds the AWS Marketplace permissions listed in AWS's model access documentation.

**Confirm regional availability.** The app's `inferenceBedrockRegion` key names the Amazon Bedrock region. Check AWS's list of models by region and make sure that each Claude model you intend to deploy is offered in the region you plan to set there.

**In a commercial AWS account:**

1. Open the Amazon Bedrock console for that region.
2. Go to the **Model catalog** and select a Claude model.
3. Submit the use case details if AWS asks for them.
4. Send one request to the model, for example from the console's playground.
5. Repeat for each model you plan to deploy.

The request in step 4 has consequences beyond testing. With it, you accept the model's end user license agreement, and AWS enables the model for everyone in the account. End users do not need the AWS Marketplace permissions.

**In an AWS GovCloud (US) account:** the order matters. Enable the models in the linked commercial AWS account first, and then enable them in the GovCloud account. AWS describes the procedure under "Access Amazon Bedrock foundation models in AWS GovCloud (US)".